**Seen or unseen in a Zoom meeting**

Whether a bot shows up in a Zoom meeting depends on how it is built, and the authentication method differs too. According to the Meeting SDK Bot (Linux) guide in the partner-built Zoom plugin for Claude, invisible read-only operation through a REST API trigger and a webhook describes the RTMS bot. A place in the participant list, authenticated with a JWT together with an OBF ("on behalf of") token, describes the Meeting SDK bot.